**Hi, total newcomer. How do I get to try MCP tunnels on Claude Platform, and will the same material cover Claude Enterprise?**

You need to ask first. MCP tunnels on Claude Platform are in research preview, and trying them starts with an access request at https://claude.com/form/mcp-tunnels.

Claude Enterprise is covered on its own, under the title "MCP tunnels in Claude Enterprise." If that's the product you're working with, look there. The research preview status and the request form above are the ones that apply to Claude Platform.